**Q: My edit tool shows "Success" in the MCP Inspector. That means I'm done testing it, doesn't it?**

One step remains: read the data back. For a tool that changes something, such as an `edit_document` tool on a Python MCP server, the test in the MCP Inspector has three parts. Fill in the fields, for example `doc_id` as deposition.md, `old_str` (the text to replace) as "This" and `new_str` (the new text) as "A report". Run the tool to see whether it succeeds. Then switch to your read tool, such as `read_doc_contents`, and run it on the same document to verify that the change was applied. Here the text should now start with "A report".